**Q: Newbie question! I gave Claude Fable 5.1 a loose brief, "add a notifications feature", and got bonus fixes and a pile of tests. Can prompting tame that, and at what cost?**

Prompting works well here. Given an open-ended feature, Claude Fable 5.1 delivers what you requested and sometimes more: it might repair nearby code, extend behavior you never mentioned, or commit more test files than the change warrants. It responds well to explicit directions about what to leave out. Anthropic's scope instruction tells it to report unrelated bugs as follow-ups, build only the best-supported reading of an ambiguous task, and limit committed tests, while still implementing every requested behavior completely. With that instruction, unrequested additions and committed test code drop substantially, with no measurable change in task success.